# Worked Example: Checking PKCE Hashing Against a Known Pair

Suppose a developer has written PKCE code for a Zoom integration and wants to confirm that the hashing step is right. PKCE, short for Proof Key for Code Exchange, is the OAuth 2.0 security extension that follows RFC 7636 (https://datatracker.ietf.org/doc/html/rfc7636). A client using it keeps a random code verifier and sends a code challenge, which under the S256 method is a SHA256 hash of the verifier.

The Zoom plugin's PKCE guide, in the plugin's OAuth skill in Anthropic's knowledge-work-plugins GitHub repository, offers three tests. One checks the format of the verifier and the challenge, one checks SHA256 hashing against a known pair, and one exercises the token exchange with curl against `https://zoom.us/oauth/token`. This example runs the middle test in Node.js.

```javascript
const crypto = require('crypto');

const verifier = "dBjftJeZ4CVP-mB92K27uhbUJU1p1r_wW1gFWFOEjXk";
const expected_challenge = "E9Melhoa2OwvFrEMTJguCHaoeK1t8URWbuGJSstw-cM";

const computed_challenge = crypto
  .createHash('sha256')
  .update(verifier)
  .digest('base64url');

console.log(computed_challenge === expected_challenge); // Should be true
```

The script fixes the verifier instead of generating a random one, which gives it a known answer to compare with. `crypto.createHash('sha256')` creates the hash, `.update(verifier)` feeds it the test string, and `.digest('base64url')` returns the encoded result. The last line compares that result with `expected_challenge` and should print `true`.

This test covers only the hashing. The developer still has two checks from the guide's list to run: the format test on the generated code_verifier and code_challenge, and the curl request to Zoom's token endpoint.